**Which key do I need to read our Claude Enterprise custom roles?**

*I assumed everything under `client.beta.organization` takes an `sk-ant-admin` key, so I asked for one. Our primary owner says that's the wrong thing. Who's right?*

Your primary owner is right. Claude Enterprise organizations don't use an `sk-ant-admin` key for the Claude Enterprise Analytics API (`.analytics`), the role-based access control endpoints (`.rbac_groups`, `.rbac_roles`) or spend limits (`.spend_limits`). They use a scoped key, which the primary owner creates in claude.ai with the scopes that match the endpoints being called.

For reading custom roles, the scope is `read:members`. Ask the primary owner for a claude.ai key with that scope, and use it for your custom-role reads in the Anthropic SDK.